On his first day with Claude Code, a junior developer at a fitness app company asked for an entire authentication system in one sentence and was disappointed by what came back.

Anthropic's guide "How to scale agentic coding across your engineering organization" describes this as a predictable issue: new users sometimes give agentic tools overly broad tasks without sufficient context, which leads to frustrating results. It recommends test-driven development, in which tests come before the implementation, because that provides structure and clear success criteria.

The method starts with writing tests that define success: required functionality, edge cases and error handling. Features are then implemented incrementally, with just enough code to make one test pass at a time. Authentication is the guide's own example. The developer might begin with basic login validation, then add password hashing, then add session management.